# On-call runbook: 403, 404, and absent sessions in a Compliance API export

Use this runbook when a job that pulls session transcripts from the Compliance API raises an alert. The job reads the local session endpoints (sessions on users' machines) and the remote session endpoints (sessions in the cloud). Both are available to Claude Enterprise organizations only.

## Alert: calls return 403 Forbidden

Look at the first characters of the configured key. A key in the form `sk-ant-admin01-...` is an Admin API key, and both endpoint families reject it with 403 Forbidden. Replace it with a Compliance Access Key that has the `read:compliance_user_data` scope.

## Alert: one local session returns 404

Check whether zero data retention (ZDR) is in effect for the session. When it is, the retrieve endpoint and the messages endpoint both answer 404, and the session does not appear in list results either.

## Alert: an expected session never shows up

Four categories are never returned by the session endpoints. Compare the session with each one before escalating:

| Category | Detail |
| --- | --- |
| Claude Code outside the covered sign-in | Authenticated with a Claude Console Developer API key, or run through a third-party cloud platform |
| Claude Code cloud sessions | Left out unless they belong to a project in the new projects experience |
| Organizations with HIPAA readiness enabled | Local sessions from any product besides Cowork and Claude Code are left out |
| ZDR | Local sessions under ZDR are left out |

A match with any row means that the endpoints are behaving as designed. Record the category in the ticket.